Samir has written a function that hands back his AWS keys, because his ticketing app runs outside Node.js, where the default AWS credential provider chain isn't available. He is unsure how to attach it to his Claude client: should he pass the keys, the function, or something wrapped around the function? He also needs requests tied to the `us-east-1` region.

In the Anthropic SDK for AWS Bedrock (`@anthropic-ai/bedrock-sdk`), the `providerChainResolver` option of `AnthropicBedrock` takes an async function that returns the credential provider function. There are two layers: the resolver returns the provider, and the provider returns the credentials. The `awsRegion` option sets the AWS region.

```js
import { AnthropicBedrock } from '@anthropic-ai/bedrock-sdk';

const customCredentialProvider = async () => {
  return {
    accessKeyId: 'your-aws-access-key-id',
    secretAccessKey: 'your-aws-secret-access-key',
  };
};

const client = new AnthropicBedrock({
  awsRegion: 'us-east-1',
  providerChainResolver: async () => {
    return customCredentialProvider;
  },
});
```

Samir's JavaScript returns `customCredentialProvider` itself from the resolver, without calling it.